**Seeing an oversized conversation or a failed compaction in Claude Code**

Two situations became visible in the July 20, 2026 release of Claude Code (version 2.1.216). The first was a conversation that had grown larger than the context window, which produced an explicit warning in the output of `/context`. The second was a compaction that did not succeed, which was presented as an error from the `/compact` command.